While writing a client library for a university's IT department, Tomasz reaches the call that lists what staff members have entered about how they like things done. He needs to know what the returned data is called and what it represents, so that he can label it correctly in his code.

The answer is `UserPreferenceListResponse`, an object in Anthropic's Compliance API. It is the response type of this endpoint, which is in beta:

```
GET /v1/compliance/organizations/{org_uuid}/user_preferences
```

Anthropic describes the object as "The personal preferences a member of the organization has written in their settings." The content therefore comes from the members themselves, who wrote it in their own settings. Tomasz names his wrapper type `UserPreferenceListResponse` to match, copies that description into its comment, and adds a line recording the endpoint's beta status.